**Q: Claude Rust SDK, message batches: which `use` lines? I tried importing `StopReason` from the batches module along with everything else.**

You need two paths. The batch-specific types of the Message Batches API live in `anthropic::types::messages::batches`, while `StopReason` is imported from one level up, `anthropic::types::messages`:

```rust
use anthropic::types::messages::StopReason;
use anthropic::types::messages::batches::{
    BatchCreateRequest, BatchCreateRequestParams, MessageBatchProcessingStatus, MessageBatchResult,
};
```

`BatchCreateRequestParams` holds one request's model, messages and token limit, and `BatchCreateRequest` pairs those params with a custom ID. `MessageBatchProcessingStatus` tells you whether the batch has ended, and `MessageBatchResult` describes the outcome of a single request. `StopReason` is what you match on to see why a returned message stopped.